**`null` in `user.email_address` and `workspace_id`**

`user.email_address` on a Compliance API local session (Claude Enterprise, run on a user's machine) is `null` in two cases: the account was deleted, or the user is no longer a member of an organization the key can read. `workspace_id` is `null` when the session had no associated workspace. `user.id` is different, as it is always set and outlasts account deletion. An excerpt of a session object with both nulls:

```json
{
  "workspace_id": null,
  "user": {
    "id": "user_01HqRsTuVwXyZaBcDeFgHiJk",
    "email_address": null
  }
}
```